**Why only the legitimate app gets the Zoom tokens**

Two parties may try to redeem the same Zoom authorization code: the app that started the flow and an attacker who intercepted it. Zoom responds to the attempt with a demand, "Provide code_verifier", meaning the secret the app created at the start. Only the real app can supply the correct value and receive tokens, while the attacker's exchange fails for lack of the original. The mechanism behind this outcome, as described in the Zoom plugin's guide in Anthropic's knowledge-work-plugins repository, is PKCE (Proof Key for Code Exchange).